`agent-tuning` is one of the skills in the Zeeg plugin for Claude. It tells Claude to review the calls of a Zeeg AI phone agent through the Zeeg MCP tools and then to suggest concrete improvements to that agent's prompt, greetings and routing. Of those suggestions, Claude is to apply the ones that the user approves.